Old tool results take up a lot of room in a data-analysis assistant's conversation history, so its author added a function that shortens them before each new Claude API call. He also moves "important" messages toward the end of the list. Now he wonders whether this housekeeping is working against him.

Code like this changes earlier turns, and `/claude-api preserved-thinking-migration` is the follow-up subcommand for it. It applies when a loop edits, trims or reorders earlier messages, `system` or `tools` between calls. His function trims and reorders messages, so it qualifies.

The route there in `/claude-api latency-optimize` is to read the loop first, say where the change happens, and offer the migration once; on a yes, the work carries on in the same session. For a loop in which nothing changes earlier turns, the workflow reports that finding, and the migration isn't called for.